Tool discovery, in the zoom-mcp runbook of the partner-built Zoom plugin for Claude, is the check that a client can see the tools offered by the Zoom MCP server. The runbook treats it as working when four tools are visible: `recordings_list`, `search_meetings`, `get_meeting_assets` and `get_recording_resource`. It adds one conditional step: if the client exposes raw protocol inspection, the developer should also verify that `tools/list` succeeds.